Post-migration verification for Claude Enterprise covers up to four checks once Standard and Premium seats have become Claude Enterprise seats. In Organization settings → Billing, admins confirm the number of Claude Enterprise seats matches expectations. In Organization settings → Members, they spot-check that users hold the Claude Enterprise seat. In Organization settings → Usage, they verify org-level and individual spend caps. Organizations using SCIM with group mappings enabled also confirm that group assignments reference the new seat type.